# How to find out why memory is missing after a Claude Desktop migration to Claude Enterprise

Use these checks when a user moved from Claude Desktop on a cloud provider (Claude third-party) to Claude Enterprise and expected the word-for-word memory copy, which Anthropic enables per organization.

1. **Confirm that the key is still deployed.** If Anthropic enabled memory migration after this computer migrated, the copy still happens, but only while `importThirdPartyHistoryIntoOrgUUID` remains on the computer.

2. **Ask about the toggle in Claude (third-party).** When **Use memory in sessions** under **Settings > Your Claude** was off at the moment Claude Desktop ran the copy, Claude copied nothing for that user. It makes no second attempt, and turning the toggle on afterward does not trigger one.

3. **Compare the missing item with the known exclusions.** Among other things, Claude omits **Instructions for Claude**, notes that share a name with a note already in Claude Enterprise on that computer, memory whose ownership by the organization Claude can't confirm, and the memory of any project whose memory Claude Desktop had already begun moving to the user's Claude account.

4. **For a project that moved to the Claude account without memory, check the user's memory setting in Claude Enterprise.** If it was off during the move, the project went alone and its memory stayed in Claude Enterprise on the computer.

5. **Ask whether Anthropic has turned on the later upload for the organization.** With it on, Claude Desktop 7.37095.0 or later adds the memory to the project in the account once memory is on for the user. It adds nothing if the user has shared or archived the project since the move, or if the organization is HIPAA-ready.